An approved script should not unlock a different script, or the same one on another page. For Claude's beta browser toolset in the TypeScript SDK, an approval callable can enforce this by remembering each yes under a key built from member, URL and input. It lets ungated members through and questions a person (via your `askUser()`) about `javascript_exec` and `file_upload`. Without an `http` or `https` tab URL, nothing is remembered and the question repeats each time. The remembered keys live in a set called `granted`.

```typescript
import type { BetaConfirmContext } from "@anthropic-ai/sdk/helpers/beta/toolsets";

const GATED = new Set(["javascript_exec", "file_upload"]);

const shown = (value: unknown): string =>
  JSON.stringify(value, null, 2).replace(
    /[^\n\x20-\x7e]/g,
    (match) => `\\u${match.charCodeAt(0).toString(16).padStart(4, "0")}`
  );

const makeConfirm = () => {
  const granted = new Set<string>();
  return async (ctx: BetaConfirmContext): Promise<boolean> => {
    const name = ctx.member;
    if (!GATED.has(name)) {
      return true;
    }
    const detail = shown(ctx.input);
    const page = ctx.tabURL;
    const where = page ? shown(page) : "a tab with no URL";
    const question = `Allow ${name} on ${where}?\n${detail}`;
    const scheme = page === undefined ? undefined : URL.parse(page)?.protocol;
    if (scheme !== "http:" && scheme !== "https:") {
      return askUser(question);
    }
    const key = `${name} ${page} ${detail}`;
    if (!granted.has(key) && (await askUser(question))) {
      granted.add(key);
    }
    return granted.has(key);
  };
};
```